An MCP client timeout, set in a Claude Managed Agents (beta) self-hosted sandbox worker that wraps an MCP server as custom tools, produces a faster and clearer failure. A hung tool call becomes an error result and does not remain a stalled call. In Python (`mcp>=1.24`), the timeout is passed to `ClientSession` as a `timedelta`, here 60 seconds.

```python
async with (
    streamable_http_client(MCP_SERVER_URL) as (read, write, _),
    ClientSession(
        read, write, read_timeout_seconds=timedelta(seconds=60)
    ) as mcp_session,
):
    await mcp_session.initialize()
```